**Q: My understanding is that I can get a before-and-after allocation from the rebalance review without anything being saved, but the full current-versus-proposed comparison does save something. Have I got that straight?**

You have. In the portfolio-rebalance-review skill of Anthropic's Claude for Financial Advisors plugin, the allocation Before / After comparison that follows the draft rebalance plan is written without any save. The current-against-proposed comparison works differently. It is a direction the advisor asks for, not part of the standard pass, and running it saves the proposed book (the holdings as the draft plan would leave them) as a portfolio of its own on the analytics platform. Claude's offer is supposed to mention that save, and accepting the offer counts as your agreement to it.